# Where Does This Line Go? Placing Items in the initiating-coverage Model

The initiating-coverage skill, in the equity-research plugin of Anthropic's financial-services GitHub repository, gives Claude templates for an Excel financial model in its Task 2. This guide shows where several kinds of revenue and cost belong in those templates.

**If the item is revenue described by how it was sold,** it belongs in the revenue-by-channel table of Step 2. That table is used only if applicable to the company. Its groups are direct sales, e-commerce/online, wholesale/partner, retail stores and other channels.

**If the item concerns physical stores,** it goes under Retail Stores in that channel table, which has these rows:

```
Retail Stores
  Company-owned stores
  Store count
  Sales per store
```

**If the item is a direct cost of revenue,** it falls in the first part of Step 3, Model Operating Expenses, where cost of goods sold (COGS) has four components. Materials and manufacturing are product costs. Shipping and logistics form a second component, and service delivery costs form a third. The fourth component is other direct costs.

**If the item is research and development spending,** it goes in the R&D table of Step 3. Staffing figures take the rows `R&D Headcount` and `R&D Comp per head`, which are followed by `R&D Personnel Costs`. The next row is `R&D Other Costs`. The table ends with `Total R&D` and a `% of Revenue` row for that total.

Two of these templates include operating counts beside currency amounts. The channel table pairs store count with sales per store, and the R&D table pairs headcount with compensation per head.